The custom MCP (Model Context Protocol) server that learners build for the CLI chatbot in Claude Academy's course "Building with the Claude API" provides two tools. One tool reads the contents of a document, and the other updates a document. These tools reach four documents: `document.pdf`, `spreadsheet.xlsx`, `report.txt` and `spec.md`. All of them are stored in memory for simplicity, so the project requires no database. The tools are not part of the starter application and are written in later lessons.